**Newest messages first, April only: server-side or client-side?**

*Right now I download a full chat from the Compliance API, then reverse and filter it in my own code. Is there a better way?*

Let the endpoint do both. Get chat messages accepts range bounds on `created_at` and on `updated_at`, each with the suffixes `gt`, `gte`, `lt` and `lte`. It also takes an `order` parameter whose value is `asc` or `desc`. This request asks for messages created in April 2026, in descending order:

```bash
curl --fail-with-body -sS -G \
  "https://api.anthropic.com/v1/compliance/apps/chats/claude_chat_01H5CWunD7RpVJ5bHa8RCkja/messages" \
  -H "x-api-key: $ANTHROPIC_COMPLIANCE_ACCESS_KEY" \
  -H "anthropic-version: 2026-10-21" \
  --data-urlencode "created_at.gte=2026-04-01T00:00:00Z" \
  --data-urlencode "created_at.lt=2026-05-01T00:00:00Z" \
  --data-urlencode "order=desc"
```

It works for Claude Enterprise organizations, using a Compliance Access Key that has the `read:compliance_user_data` scope.